**`azure_ad_token_provider` on `Anthropic::FoundryClient`**

`azure_ad_token_provider` lets the Anthropic Ruby SDK's client for Claude in Microsoft Foundry authenticate with Microsoft Entra ID instead of an API key. Its value is a callable that returns an access token for the `Anthropic::FoundryClient::ENTRA_ID_SCOPE` scope. The SDK calls it on every attempt, retries included, so it should cache the token until the token is close to expiry. In the example, `fetch_entra_id_token` stands for your own token-fetching code.

```ruby
anthropic = Anthropic::FoundryClient.new(
  resource: "example-resource",
  azure_ad_token_provider: -> { fetch_entra_id_token(scope: Anthropic::FoundryClient::ENTRA_ID_SCOPE) }
)
```